Several automated jobs at Gareth's game studio create containers of agent memories, each running under its own AWS role. While relabelling them, he keeps a hand-made spreadsheet of which job made which container, and it has drifted out of date.

The reply to his relabelling call can help. The beta Update a Memory Store endpoint of Claude Managed Agents on Amazon Bedrock returns the memory store object, and an example response includes these two fields:

```json
{
  "backend": {"type": "managed"},
  "created_by": {
    "arn": "arn:aws:iam::111122223333:role/ExampleRole",
    "role_id": "AROAEXAMPLEID",
    "type": "role_actor"
  }
}
```

In this example, `created_by` identifies an AWS IAM role through `arn` and `role_id`, with `type` set to `"role_actor"`, while `backend` is an object whose `type` is `"managed"`. When a response has this shape, Gareth matches the role's `arn` to the job that runs under it.